**Not enabled** is a status that a connector credential can show in Claude Tag. It means the credential is stored, but no allow rule sends it to any host yet, so Claude can't use it from Slack. To fix this, an admin clicks **Enable** beside the credential and confirms, after which Claude can reach the credential's hosts with it. A connector, for reference, is how Claude Tag gives Claude its own credential for a tool, such as a Datadog API key.